**Code review: tool definitions in an MCP server**

The change under review adds a tool to a Model Context Protocol (MCP) server. The comments apply SEP-1613 (created 2025-10-06), a finalized proposal preserved as a historical record, so the current MCP specification and its changelog have the last word.

Submitted definition:

```json
{
  "name": "get_current_time",
  "description": "Returns the current server time",
  "inputSchema": null
}
```

**Comment 1, blocking.** `inputSchema` is the JSON schema for the tool's input, and SEP-1613 states that it MUST NOT be `null`. Embedded schemas also MUST be valid according to their dialect, which is the JSON Schema version they declare or else the default. The proposal's own version of this parameterless tool accepts only an empty object:

```json
{
  "name": "get_current_time",
  "description": "Returns the current server time",
  "inputSchema": {
    "type": "object",
    "additionalProperties": false
  }
}
```

**Comment 2.** No `$schema` field is needed in the corrected definition. A server MUST produce JSON Schema 2020-12 schemas by default, and the duty to include an explicit `$schema` applies when it uses a non-default dialect.

**Comment 3, follow-up.** Before release, find out whether any older tool schemas on this server were written assuming draft-07. Any that remain in that dialect need the label, which is also the suggested first step of migration:

```json
"$schema": "http://json-schema.org/draft-07/schema#"
```

The second step is updating them to 2020-12 features. Replace `dependencies` with `dependentSchemas` and `dependentRequired`, and express positional array validation with `prefixItems`.